**C++17 and the Zoom Video SDK for Linux**

C++17 is the language standard that the Zoom Video SDK for Linux requires, according to "Common Build Errors", a troubleshooting guide in the partner-built Zoom plugin for Claude. Two CMake settings select the standard and make it mandatory:

```cmake
set(CMAKE_CXX_STANDARD 17)
set(CMAKE_CXX_STANDARD_REQUIRED ON)
```

The guide presents this pair of lines under its compiler errors, as the solution for the message "ISO C++17 does not allow dynamic exception specifications".